# Lab exercise: predict the size, resize, then normalize a point (Python)

This lab prepares a 1920×1080 screenshot for a Claude model on the standard resolution tier, using Anthropic's reference helper.

```python
import math


def count_image_tokens(width: int, height: int) -> int:
    return math.ceil(width / 28) * math.ceil(height / 28)


def resized_size(width, height, max_edge=1568, max_tokens=1568):
    def fits(w: int, h: int) -> bool:
        return (
            math.ceil(w / 28) * 28 <= max_edge
            and math.ceil(h / 28) * 28 <= max_edge
            and count_image_tokens(w, h) <= max_tokens
        )

    if fits(width, height):
        return (width, height)
    if height > width:
        resized_h, resized_w = resized_size(height, width, max_edge, max_tokens)
        return (resized_w, resized_h)

    aspect_ratio = width / height
    lo, hi = 1, width
    while lo + 1 < hi:
        mid = (lo + hi) // 2
        if fits(mid, max(round(mid / aspect_ratio), 1)):
            lo = mid
        else:
            hi = mid
    return (lo, max(round(lo / aspect_ratio), 1))
```

**Part 1: read the helper.** `fits` rounds each side up to a multiple of 28 and compares it with `max_edge`, then compares the count of 28×28 patches with `max_tokens`. The binary search runs along the long edge from `lo, hi = 1, width`. Portrait images are handled by a recursive call with the dimensions swapped. The defaults are standard-tier limits, and the result is the size before padding.

**Part 2: apply it.** The screenshot yields `(1456, 819)`, and a 1075×1520 scan yields `(924, 1307)`. No pixels have changed yet, because the function only returns numbers. An image library performs the resize, for example Pillow's `image.resize(resized_size(*image.size))`.

**Part 3: send it.** Upload the 1456×819 file with no padding added. Claude supplies the padding, which does not move the origin. Ask explicitly for pixel coordinates in the prompt.

**Part 4: normalize.** Suppose the returned point is `[728, 273]`. It can be used on the sent file as it stands. Dividing by 1456 and 819 gives 0.5 and about 0.333. Dividing y by the padded height of 840 gives 0.325, and dividing by the original 1080 gives about 0.253. Both of those are wrong.